The Claude apps gateway is deployed as a single stateless container. The container runs on Linux, and a PostgreSQL database backs it. This is the form in which an organization self-hosts the gateway, which serves as a control plane for running Claude Code on Amazon Bedrock, Google Cloud, or Microsoft Foundry.